A plant's IT analyst is hooking up an in-house system that Claude for Manufacturing does not connect to out of the box, and she needs to know what shape the incoming data should be mapped into so the other skills can use it.

In this plugin (anthropics/claude-plugins-official), the answer is the handoff contract `consolidated-dataset.md` in `shared/contracts/`. A handoff contract defines the shape one skill emits and another consumes. This one is emitted by the `data-consolidate` skill, consumed by every data-dependent skill, and named as the mapping target for `custom-connector`. It is used in chains 1 and 3, two of the plugin's numbered sequences of skills. Because every data-dependent skill reads this single shape, it is the file she works from when deciding where each field of her system belongs.